A game studio's tools lead has written skills that spell out exactly how the team commits and opens pull requests. He would like Claude to follow those skills without also receiving Claude Code's own guidance on the same subject.

The Claude Code setting `includeGitInstructions` fits this case. It is a Boolean that defaults to `true`. Switching it to `false` removes two things together: the built-in commit and pull request instructions, and the git status snapshot (branch names, `user.name`, `git status` output and recent commits read at the start of a conversation).

```json
{
  "includeGitInstructions": false
}
```

The key is accepted in any settings file: the user file `~/.claude/settings.json`, the project file `.claude/settings.json`, the local file `.claude/settings.local.json`, or managed settings. He puts it in the project file. `CLAUDE_CODE_DISABLE_GIT_INSTRUCTIONS` takes precedence over the key for one session.